An engineering head at a telecom operator has been handed yet another document about scaling AI. Before spending an afternoon on it, he wants to know who wrote it, whom it is for and what experience stands behind its advice.

For the guide "Deploying AI from pilot to production", Anthropic's September 14, 2026 article answers all three. Anthropic worked with Accenture to put it together, and describes it as a practical blueprint to help CIOs and technical leaders get AI programs from pilot into production. Its material comes from two places. One is what Anthropic observed in enterprise deployments built on Claude. The other is what Accenture saw in the implementations it guided across industries and geographies. As a technical leader, the engineering head belongs to the audience the guide was written for.